A silence counter is harness code that tracks how many consecutive tool-calling steps from Claude Fable 5.2 leave the user with nothing to read. A step counts as silent when it contains no `text` block and no `thinking` block with text. After several such steps in a row, the harness sends the model a reminder to report. The counter has to run with `thinking.display` at `"updates"` (beta, `thinking-display-updates-2026-08-18` header) or `"summarized"`, since every `thinking` block is empty at `"omitted"`. It is usable only on platforms that support mid-conversation system messages.